**What goes in the callback URL field for Claude?**

Enter `https://claude.ai/api/mcp/auth_callback` when an authorization server asks for the callback URL of a client that a Claude MCP connector will use, and keep a record of the client ID. You do this registration by hand when two other options are both unsupported by the server: dynamic client registration, and Claude's OAuth client, which is based on a Client ID Metadata Document. In the Claude Enterprise setup for OAuth through an MCP tunnel, a client created this way is called your own OAuth client.